In a Claude organization set up with HIPAA readiness or another regulated configuration, members find both skills and skill sharing turned off until an admin enables them. Team plans begin differently, as do Enterprise plans with no skills preference set: for them, sharing is switched on from the start. The default in those cases belongs to the Skill sharing toggle specifically. "Share with groups" and "Share with organization" are separate toggles, and each defaults to off.